Marisol runs operations for a chain of bike shops. In March she had Claude put a revenue chart into a shared planning page, drawing on figures from one of her connected tools. Weeks later she opened the page before a meeting and found the bars exactly where they had been, although sales had clearly moved.

Nothing is broken. Her page is in Claude Docs, the paid-plan feature for living documents, which are rich-text pages that people and Claude write together. Claude can pull data from connected tools into charts and diagrams on such a page, but what it embeds is a snapshot and not a live feed. The chart keeps the values it had when Claude made it and does not update on its own. It changes only when someone asks Claude to refresh it, so Marisol should treat the March bars as March data until she makes that request.